Getting a photo of handwritten equations or a class syllabus into a conversation with Claude can be done in two ways. One is to drag the files and drop them into the chat box area. The other suits someone who prefers to browse for the files: click the (+) button, which sits in the chat bar, and select what to upload.